**Q: Is there an effort setting above `high` but short of `max`? My coding agent runs for about an hour.**

There is: `xhigh`. This level of the effort parameter was added on Claude Opus 4.7 on April 16, 2026, and it sits between `high` and `max`.

It is tuned for long-running agentic and coding tasks, meaning those that last over 30 minutes and have token budgets in the millions. An hour-long coding run meets the duration it was designed for, so compare your token budget with that scale as well.

You don't need a beta header to use `xhigh` on Claude Opus 4.7.